Hillclimb's status table, used when hill-climbing (working to improve a Claude app against its eval over several rounds), shows the eval's `perf_fields` as columns. In an eval built with `/claude-api build-eval`, `perf_fields` are the side-channel metrics picked at setup, meaning per-case measurements besides output quality, and they are kept in `_state.json`. The full viewer of the eval report displays the same metrics as columns. A metric that was not picked appears in neither view.